Halfway through a lunch break on a building site, an electrician named Dele is trying to get the newest version of the Claude app onto his Android phone, because the latest features aren't showing for him. He has opened the Google Play Store app and tapped the profile icon at the top right. Now he isn't sure what to pick.

The option he needs is "Manage apps & device." In a manual update of Claude for Android, it is the tap that comes directly after the profile icon, the third step of five. From there, Dele looks under Updates available and taps "See details," then taps "Update" next to Claude for Android. The whole sequence follows Google's instructions for the Play Store.